Before a junior associate sends his first company valuation up to a senior banker, he wants a way to catch mistakes that a single read-through would miss. Anthropic's financial-services repository on GitHub includes the dcf-model skill, which guides the building of discounted cash flow (DCF) models, and it lists four quality-control practices he can follow. The first is to cross-check calculations by verifying the math in more than one way. The second is to stress test assumptions by running sensitivity analysis, to confirm that the model is robust. Third comes peer review, meaning that someone else checks the formulas. The last is version control: saving versions as the work progresses. For the associate, that means handing the formulas to a colleague before the senior banker sees them.